Totaling figures from a document or ranking items takes a few reasoning steps, and for tool-free requests of that kind Claude Sonnet 5.5 should run with adaptive thinking. The alternative gives the model no thinking before its answer when tools are absent, scores lower on these tasks, and gains nothing from the prompt line "Think the problem through before you answer." That setting to avoid here on the Claude API is `thinking: {"type": "between_tools"}`.